Files from one matter are off limits while working on another unless `Cross-matter context` is `on`. With matter workspaces enabled in Anthropic's commercial-legal plugin, context and overrides specific to the active matter come from its `matter.md`, and outputs are saved in `~/.claude/plugins/config/claude-for-legal/commercial-legal/matters/<matter-slug>/`. Claude receives these instructions from the escalation-flagger skill, which routes contract issues to approvers and is published in the anthropics/claude-for-legal repository.